Coming from front-end work, Olu wants his Claude Code mod to show a reminder five seconds after the session opens and to repeat another check regularly. Out of habit he reaches for the browser's usual delay and repeat functions.

The mods API, which every hook receives as `$`, has its own pair. `$.clock.every` takes the place of `setInterval`, and `$.clock.after` takes the place of `setTimeout`. The delay, in milliseconds, is the first argument, so `$.clock.after(5000, fn)` calls `fn` once, five seconds from now.

```javascript
on('session.start', async ($, e, next) => {
  $.clock.after(5000, () => $.ui.toast('Pull the latest main branch'))
  const timer = $.clock.every(60_000, () => $.ui.log('still watching'))
  // Stop the repeating timer after ten minutes
  $.clock.after(600_000, () => timer.cancel())
  return next(e)
})
```

Both methods return a timer with a `cancel()` method. When Olu needs the current time, `await $.clock.now()` gives it in milliseconds.